An insurance-fraud training platform already wraps every Claude API call in its own routing layer, which decides where each message goes. The team would like declined requests to pass through that same layer instead of being redirected somewhere out of sight.

Claude Platform allows this. A developer can detect a refusal (a request that the model declined) in application code and send that request to a different model from there. This is called your own retry, and it sits beside two other ways of falling back: server-side fallback, and client-side fallback through SDK middleware such as Python's `BetaRefusalFallbackMiddleware`.

Anthropic's example "Retrying a refused request on another model" walks through the pattern. Cloud platforms add conditions. On Microsoft Foundry, fast mode has its own model IDs, so each fallback should name a deployment of a different model, without `-fast`. On Claude Models on Google Cloud (Google managed), don't send the `fast-mode-2026-02-01` beta.